A script that makes many Plugins API reads in a Claude Enterprise organization draws on one shared budget of 300 requests per minute. Every Plugins API `GET` request and every validation request counts toward it. The budget belongs to the organization where the key was created, or to the parent organization for a key that lacks its own organization. Calls to the Claude API's Get Plugin Marketplace endpoint, `GET /v1/organizations/plugin_marketplaces/{marketplace_id}`, fall under this limit.